**Decision guide: special cases when writing a Claude Security report**

The Claude Security plugin for Claude Code delivers scan results as `CLAUDE-SECURITY-RESULTS.md`, built from `findings.json`. Its report spec settles several situations in advance.

**Does the finding concern a hard-coded credential?** Check `cwe_id` and `other_cwe_ids` for CWE-798, CWE-259, CWE-321 or CWE-671. On a changes or commit scan, findings normally carry a "Link to the change" line naming the changed line involved in the attack. A credential finding omits it, because the line it would name is the credential. The JSONL and SARIF outputs already leave that link out.

**Does the finding appear in `coverage.severityLowered`?** Then the verification panel's confirming voters judged it less severe than its researchers had, and the workflow already reduced the rating. The entry records both values. Report the severity from `findings.json`, which is final, note the reduction in the finding's **Verification.** line, and do not reinstate the higher rating.

**Does the scanned code contain a control byte, such as an escape sequence?** Describe it instead of reproducing it. Newline (`\n`) and tab (`\t`) are the only control characters allowed, since a terminal displaying the report could let an escape sequence alter what the reader sees.

**Are there more than twenty findings?** Write in batches. A single call with all of them may exceed the model's output limit, and a Write truncated there is refused in its entirety. Put the opening paragraph, Coverage, the first twenty findings and What was verified in the first Write, then use Edit for each additional twenty, inserting them above the `## What was verified` heading.